**Q: We already ship an MCP connector for our product. My teammate says adding a skill would help us stand out against competing connectors. Does Anthropic agree?**

Yes, that is Anthropic's stated position. The "Distribution and sharing" chapter of its "The Complete Guide to Building Skills for Claude" says, "Skills make your MCP integration more complete." An MCP server gives Claude access to a service, and a skill is a folder of instructions that teaches Claude a workflow for using it. The guide's argument concerns the moment when users compare connectors. In Anthropic's view, connectors that come with skills offer a faster path to value, and that gives their makers an edge over MCP-only alternatives.